**Capabilities settings, `allowed_hosts` and per-tool lists: three layers**

The Capabilities page, `allowed_hosts` and the per-tool domain lists are the three sources of limits on `web_search` and `web_fetch` in a Claude Managed Agents session (beta header `managed-agents-2026-04-01`). The Capabilities page of the Claude Console holds organization-wide web settings. `allowed_hosts` is the host list of a cloud environment, and it affects the web tools only when that environment uses `limited` networking. The per-tool lists, `allowed_domains` or `blocked_domains`, belong to the agent itself and are set on each web tool's entry in the agent toolset.